**Pairwise comparison versus pointwise rubric**

Pairwise comparison and the pointwise rubric are two ways of using a model judge in a Claude app eval, and they report different numbers.

| Method | What the judge sees | Number produced | Fits |
|---|---|---|---|
| Pairwise comparison | The input and two outputs | Win rate against a baseline | Comparative questions: a migration, v1 vs v2 |
| Pointwise rubric | The input, one output and a rubric | Absolute score per case | No baseline exists, or a per-case number is wanted |

The number that the team needs decides which method to use.